**Our senior analysts carry a lot of house knowledge in their heads. If we write it up as a custom Skill for Claude, how does it get in, and does someone need to call it by name each time?**

A custom Agent Skill is meant for exactly that material: domain expertise and organizational knowledge. Three routes exist for getting one in place. You can upload it through the Skills API, create it in Claude Code, or add it in claude.ai settings.

Nobody has to invoke it by name. Custom Skills work the same way as Anthropic's pre-built PowerPoint, Excel, Word and PDF Skills. On a supported model such as `claude-opus-5-5`, once the Skill is available in your environment, Claude uses it automatically when it is relevant to the request.